Three notes sit in the scratch file of a developer building a birdsong field-guide app in Rust. The first describes a call to Claude that seems to misbehave in the client library. The second asks how a builder method is meant to be used. The third is an idea for a helper she would like to have. She has been guessing at a different contact for each one.

All three go to the same place. For the Anthropic Rust SDK, the `anthropic` crate, a bug report, a question and a suggestion are each filed as a GitHub issue at https://github.com/anthropics/anthropic-sdk-rust/issues.

Before filing the bug, she gathers detail. The SDK logs through the `tracing` crate, so she adds `tracing_subscriber::fmt::init()` and runs with `RUST_LOG=anthropic=debug` to see each request and response. She notes her crate release too, since the SDK is in beta.